**Our copier only does black and white, and it's not great. Will color-coded handouts from the lesson skill fall apart?**

The accessibility rules of the `k12-lesson-plan-creation` skill, part of Claude for Teachers, exist because the pages get photocopied. Meaning must live in the words, never in color, position or decoration alone. Directions point students to "the Evidence column," never "the box on the right." Color is welcome, but it can't be the only thing carrying meaning. Every write-in space is labeled with what goes in it, and anything drawn rather than written, like a number line, states its task in words.